**I set `MAX_THINKING_TOKENS` to `0` in my saved local environment. Is that all I need to stop extended thinking on Opus 5 in Claude Desktop?**

On Opus 5 it takes a second setting. In addition to `MAX_THINKING_TOKENS=0` in a saved local environment or the local environment editor, you have to select effort `high` or lower, and you have to do it before the Code tab session starts. In the current layout, open the model picker and choose a level under **Effort**.

If your session already began at a level above `high`, start a new session at `high` or lower.